Attestation retention for Security posture in claude.ai has two end points. An attestation, the record of how an organization stands on a security control, consists of fields and a comment (a saved written answer). Anthropic stores both until someone clears the attestation, or until Anthropic deletes them along with the organization. One exception applies: when an error occurs during clearing or replacing an attestation, its comment might remain stored.